`key` is the name of a Claude Enterprise project tag key (beta), such as `cost_code`, and you send it to set or remove tags on a claude.ai project. The same tag key also has an `id`, which you send to add a value to its list. In the Python SDK:

```python
client = anthropic.Anthropic()

tag_value = client.beta.organization.apps.project_tag_keys.values.create(
    "tkey_011CApj74oBi3YEPAowfXi4W",
    value="CC-4410",
)
```

Everyone in the organization can see tag key names and values, so keep sensitive information out of them.